Before opening his bakery at dawn, Felix wants flour prices from his supplier's members-only site waiting for him, gathered while he sleeps.

A Claude scheduled task that runs in the cloud browser can do that with a saved login set to "Always allow," the mode where Claude can sign in without asking. Saved logins are in beta, rolling out gradually on Pro, Max, and Ultra plans in the US. When the task first needs the login, Claude asks Felix to approve it for that task, which he can do on the web, in Claude for Mac, or in Claude for iOS. Subsequent runs usually proceed unprompted.

Approval means Claude can sign in and act as Felix on that site in his absence. To end that, he can change the login to "Ask every time," remove the login, or delete the task.